**Never picked an output style in Claude Code. What am I running? And how do I get back to it after trying another?**

You're on Default, the style Claude Code starts in. Default really means that no output style is selected: Claude Code adds no style instructions, and Claude works from the standard Claude Code system prompt, which is written for software engineering tasks. Returning is simple, because `default` is listed by the `/output-style` command next to the other styles and is chosen the same way:

```text
/output-style default
```

The `/output-style` command requires Claude Code v2.1.269 or later.